While wrapping a deploy command in a script, a developer at a car-wash subscription company altered the `RoleDigest` value. The AWS deploy succeeded, but the storage test reports "Anthropic could not assume the verify role".

She is setting up Amazon S3 customer-owned storage for Enterprise Frontier Safeguards (EFS, beta), where the CloudFormation command from the **Connect storage** dialog must run exactly as shown. Her roles don't have fixed names like `anthropic-efs-ingest`.

In the AWS CloudFormation console, she opens the stack whose deploy succeeded. **Created time** on its **Stack info** tab matches her first deploy for this bucket, so she does the following:

1. Deletes the stack, which leaves its bucket and KMS key behind.
2. Deletes that unused bucket, plus any failed stack with the name in the dialog's command.
3. Runs the dialog's command with the dialog's file.

An older **Created time** needs different handling, without deleting the stack.